**Continue request 404'd seconds after the last turn. Async tools in use. Thread can't be gone already?**

The async tools may explain it. Message threads on the Claude API (beta header `message-threads-2026-08-12`) don't support async tools in some cases. A continue request can return a 404 error when it sends a `tool_result` block with `status: "running"`, or when it sends a later block for a call that was reported that way. This happens in certain cases, not on every such request. If the error code is `thread_not_found`, the API can't continue the thread, and the fix is to send the full conversation in a new create request with `system` and `tools`.